**Proposal block markup in Claude for Manufacturing**

The proposal block in the Claude for Manufacturing artifact style is a `<div class="panel proposal">`. Inside it sit a `status status--warn` pill reading "Awaiting approval", an `<h3>` naming the fix, and a paragraph explaining it. The illustrative example in `shared/artifact-style.md` proposes stripping a revision suffix from part numbers while keeping the revision data in a separate column:

```html
<div class="panel proposal">
  <span class="status status--warn">Awaiting approval</span>
  <h3>Strip revision suffix</h3>
  <p>37 records match if the <code>Rev 2</code> suffix is stripped from the
     quality export's part numbers. Revision data exists on that side only and
     would be preserved in a separate column.</p>
</div>
```